An agent in the Claude Managed Agents beta can be given a toolset with selected tools turned off, such as web search and web fetch. Each unwanted tool gets an item with its name and `"enabled": false` in `configs`, while the toolset's default permission policy goes under `default_config`. Both settings are part of the `agent_toolset_20260401` entry in the CreateAgent `tools` field.

```json
{
  "tools": [
    {
      "type": "agent_toolset_20260401",
      "default_config": { "permission_policy": { "type": "auto" } },
      "configs": [
        { "name": "web_fetch", "enabled": false },
        { "name": "web_search", "enabled": false }
      ]
    }
  ]
}
```